**What happens when a Claude project's documents near the context limit**

A Claude project can hold up to 10x more content than its context window limit would otherwise allow, and response quality is maintained. As the uploaded documents come close to that limit, Claude changes its approach on its own: it searches through the project's knowledge base and brings in just what is relevant. This automatic behavior is called RAG mode, short for retrieval-augmented generation.